Priya, a graduate student, has started pasting old phone conversations with Claude into a notes app one message at a time, because the feature that ran them on her laptop is shutting down.

Claude Desktop has a built-in export for that feature, Dispatch, the retired limited beta in Claude Cowork. The steps are:

1. Open Claude Desktop on the computer she used with Dispatch, and sign in to the same Claude account.
2. Go to Settings > Desktop app and find the "Dispatch is going away" card.
3. Click "Copy to project" or "Download files."

Both options stay in Settings > Desktop app for at least 30 days after her notice appears. "Copy to project" is for Pro, Max, and Ultra plans, and accounts with zero data retention or other compliance restrictions get only "Download files." Organizations with the HIPAA configuration applied can't use either option.